**Decision guide: a ready theme or a custom design with the MakeBox plugin for Claude Code**

A person who uses Claude Code in the Claude desktop app and wants it to look different can turn to Modify Your Claude Code Desktop by MakeBox, a plugin from MakeBox AI. The Claude marketplace files it under the category Claude settings. These are the choices that it presents.

**If a finished look is enough,** choose a ready design. The plugin offers 39 themes with moving backgrounds.

**If the look should be personal,** build a design instead. According to the plugin's listing, a custom design can carry the person's colors, logo, sound, buttons and links. Someone who wants their own logo and colors to appear in Claude Code, for example, would take this route.

**If the steps are unclear,** rely on `personalize`, an item included with the plugin. It guides a person through the plugin step by step. The guidance begins with connecting the computer and extends to choosing a ready design and to building one's own theme, moving background and buttons, so it covers both routes above. The other item listed as included is `register.tsx`.

**If the developer's identity matters to the decision,** check the developer tier. This plugin's tier is Verified, which in the Claude marketplace marks plugins that come from developers whose identity Anthropic has verified.